**Q: I administer our OAuth server and have finished configuring trust for a self-hosted Claude Managed Agents deployment. What does the operator need from me now?**

For workload authorization grants, the JWTs that the deployment trades at your server for MCP server access tokens, hand the operator these values:

- Your exact issuer URL.
- Your token endpoint.
- Your scope names.
- The client ID, if you registered a client.

Include one disclosure as well. Say whether any service on those ports, or on the MCP server's ports, trusts the deployment's network. An admin API is an example of such a service. This handoff also applies if you used the dedicated Keycloak setup, which replaces only the six earlier trust steps.